**Design note: data retention in the Cyber Verification Program**

**Default.** Enrollment in Anthropic's Cyber Verification Program (CVP), which adjusts Claude's cyber safeguards for verified security professionals, comes with data retention. The requirement applies to everyone enrolled, and its purpose is to let Anthropic help monitor and mitigate cyber misuse.

**Legacy exception.** Some organizations can use CVP with legacy zero data retention (ZDR). To qualify, the organization must have had a data retention exemption for Claude Fable or Claude Mythos models made available to it before December 15, 2026. The legacy arrangement applies to internal use, meaning security work on the organization's own code, products and infrastructure. The organization's account team can provide more information.

**Amazon Bedrock.** Data retention also determines who can use CVP on Amazon Bedrock. The platform offers all three tiers (Defense Access, Red Team Access and Specialized Access), but access there requires a data retention exemption that covers CVP. An organization planning to use the program on Bedrock should confirm that its exemption covers CVP specifically.

**Planned option.** Enterprise Frontier Safeguards (EFS) concerns where the data is stored. Once EFS is generally available, eligible organizations can store data in cloud infrastructure that they control. Two forms are already open ahead of general availability:

| Who | Action | Where |
| --- | --- | --- |
| Companies | Apply for EFS | Verification Portal form at portal.anthropic.com/programs/efs-application |
| Individuals | Register interest | claude.com/form/enterprise-frontier-safeguards |